`phone:master`, Zoom's classic OAuth scope for all sub accounts' Zoom Phone information, includes call queue, shared line group (SLG) and auto receptionist APIs, as listed in the Zoom plugin for Claude. Call queue entries include "Create a call queue", "List call queues", "Delete a call queue", "Add members to a call queue", "Assign numbers to a call queue" and "Get call queue recordings". Shared line group entries include "Update a shared line group", "Delete a shared line group" and "Update an SLG policy setting". The scope also covers "List auto receptionists", "Get an auto receptionist" and "Update an auto receptionist policy".